A hardware startup decides to let developers run Claude Desktop Code sessions on their laptops again. Omar changes the setting in the Claude Desktop configuration, yet developers report that local sessions are still unavailable.

The setting is `disableDesktopLocalSessions`, which turns off Code sessions that run on the device. It can exist in two places: Claude Desktop's configuration and Claude Code's managed settings, where the key has the same name. If the key is set in both, `true` in either one turns local Code sessions off.

At this startup, a previous administrator had also put this in Claude Code's managed settings:

```json
{
  "disableDesktopLocalSessions": true
}
```

That value keeps local sessions off whatever Omar writes in the Claude Desktop configuration. To bring local sessions back, he has to make sure that neither place sets the key to `true`.